**Letting Claude read the editor's warnings itself**

Kofi retypes WebStorm's lint and syntax errors into Claude Code one at a time. With the Claude Code JetBrains plugin connected, Claude can read them directly by calling the read-only tool that hooks see as `mcp__ide__getDiagnostics`. It returns the IDE's inspection diagnostics, meaning the errors and warnings shown in the editor.

Each call covers one file. That is the file Claude specifies or, if Claude doesn't specify one, the file in the active editor. Covering both `src/auth.ts` and a second file therefore takes two calls.

Kofi can open the file and ask Claude to check the IDE's diagnostics for it. Claude Code doesn't request diagnostics from the plugin on its own after edits; Claude reads them by calling the tool.